So that actions which change something pass through approval, the tools that perform them must be marked as such. And when a tool's precondition is not met, the check should happen within the tool, with a failure message that directs the agent to its next move. Teams contributing tools to a shared agent find both requirements under "Shipping a tool" in the CONTRIBUTING-skills.md template of the anthropics/single-agent-loop-kit repository.